**Core MCP Gateway fields and their defaults**

These fields configure the MCP Gateway, the component that routes Claude's requests to private MCP servers in MCP Tunnels (private beta):

- `listen_addr`: address and port to listen on. Required.
- `tls.cert_file`: path to the TLS certificate. Required.
- `tls.key_file`: path to the TLS private key. Required.
- `routes`: mapping from hostname or prefix to upstream URL. Required.
- `log_level`: `debug`, `info`, `warn` or `error`. Defaults to `info`.
- `shutdown_timeout`: wait for in-flight requests during graceful shutdown. Defaults to `30s`.
- `tunnel_domain`: base domain for prefix route resolution. No default.